`context.setGlobalContextManager(...)` registers the OpenTelemetry context manager, and that context manager is what lets spans from the Anthropic TypeScript SDK nest under spans created by your own code. The `context` object is exported by `@opentelemetry/api`. The argument is a new `AsyncLocalStorageContextManager`, which lives in a separate package, `@opentelemetry/context-async-hooks`. This step is in addition to registering a tracer provider.

```typescript
import { context } from "@opentelemetry/api";
import { AsyncLocalStorageContextManager } from "@opentelemetry/context-async-hooks";

context.setGlobalContextManager(new AsyncLocalStorageContextManager());
```